**Q: I got a new laptop and wanted to export my chats from Claude Desktop, but Settings has no Import & export page at all. Is my install broken?**

Most likely it isn't. In Claude Desktop on third-party (3P), export and import are two settings that are off by default, and an administrator has to turn them on. The same fix applies if you see the **Import & export** page but it has no **Export…** button.

Ask your administrator to turn on export and import. With managed configuration, they do that through the `claudeAiImport` setting:

```json
{"enabled": true, "exportEnabled": true}
```

After the administrator turns both on, you do the rest yourself: export a zip file on the old device and import it on the new one.